Screenshots coming in and mouse and keyboard actions going out describe how Claude works on a desktop, and the tool for that is the computer use tool. Navigating to a webpage, reading it, and interacting with it describe how Claude works on the web, and that job belongs to the browser use tool. Each tool can be run from Anthropic's Python or TypeScript SDK through its own toolset class, in beta, with supported models such as `claude-opus-5-6`.